`code-execution-2025-05-22` is the beta header that went with the legacy, Python-only code execution tool type `code_execution_20250522` on the Claude API. The code execution tool lets Claude run code in a sandboxed container. Its current versions, `code_execution_20250825` or later, require no beta header, so a request that uses one of them does not need this value.